**The fetcher's tool list in a three-agent split**

The fetcher in a Claude Managed Agents (beta) lead/fetcher/writer split holds only `web_fetch` and `web_search`, each with `allowed_domains`. In Python:

```python
tools = [
    {
        "type": "agent_toolset_20260401",
        "default_config": {"enabled": False},
        "configs": [
            {"name": "web_fetch", "enabled": True, "allowed_domains": ["help.example.com"]},
            {"name": "web_search", "enabled": True, "allowed_domains": ["help.example.com"]},
        ],
    },
]
```

The lead has no built-in tools. The writer has no web tools, and holds those that write files, run commands, or change records. The fetcher remains an exit for data: it can send some of what it reads to sites on its `web_fetch` list and to the search provider in its queries.